Priya runs a two-person software shop and has written one enormous prompt that asks Claude to read customer interview notes, pull out the themes, draft a product brief and polish it for investors, all in a single reply. She keeps enlarging the prompt whenever something slips.

The pattern that fits her job is a chaining workflow. A chaining workflow takes one large task, breaks it into smaller subtasks that run in sequence, and spreads the work over several focused requests to Claude rather than asking Claude to handle everything at once.

For Priya, that means four requests instead of one: extract the themes from the notes, choose the themes worth pursuing, draft the brief from those themes, and revise the draft for an investor audience. Each request carries only the instructions for its own subtask.